Audio comes first and transcription second in the session-join order that the partner-built Zoom plugin recommends for the Windows Video SDK. Inside the `onSessionJoin()` delegate callback, the two calls run in this sequence, where `transcription` is the example's `TranscriptionManager`:

```cpp
sdk->getAudioHelper()->startAudio();  // Connect audio first
transcription->StartTranscription();
```

Captions fail to arrive when audio is not connected, and also when nobody is speaking, according to the plugin's guide in anthropics/knowledge-work-plugins. It lists this ordering as the fix for the issue titled "No Messages Received".